**Q: Why would removing instructions from a prompt make Opus 5.5 more accurate? I'd like the concrete failures.**

Anthropic named three in its customer support test, where the Claude Code command /claude-api prompt-audit stripped planted anti-patterns from legacy prompts migrated from Opus 4.8 to Opus 5.5, and accuracy rose by around 2 percentage points. First, a retired thinking setting had made the API reject every routing request outright. Second, a pair of contradictory refund rules had led Opus 5.5 to withhold four refunds it owed while it asked the customer to confirm. Third, a manual scratchpad had collided with Opus 5.5's built-in thinking: on three tickets the model wrote the tool call inside its reasoning and never executed it.